Settings > Account, found at claude.ai/settings/account in the web version of Claude, is where you sign out of your Claude account on all devices at once. The option belongs to the web version: it is not currently available in the Claude mobile apps for iOS or Android. Someone who normally uses Claude on a phone therefore needs to open claude.ai in a web browser to use it.